# Thinking titles on the Claude Messages API

When Claude reasons at length before answering, a streaming application can go a long time with nothing to put on screen. Thinking titles fill that gap. A thinking title is a brief status line naming what Claude is working on at the moment, and the titles stream while the reasoning is under way so that an interface can display progress. The feature is in beta on the Messages API.

A response's reasoning is carried in thinking blocks, and the `display` setting inside the request's `thinking` field controls what those blocks show. With `display` set to `"titles"`, the titles occupy the place where a summary of the thinking would otherwise appear. The two are therefore alternatives: one request receives titles or summaries, and cannot receive both.

Titles are supported on Claude 4 and later models. They are not tied to one thinking mode, since they work with adaptive thinking as well as with extended thinking.

Three things turn the feature on:

1. The request is streamed.
2. `thinking.display` has the value `"titles"`.
3. The beta header `thinking-display-titles-2026-12-01` goes with every request.

Leaving out the header makes the API reject `"titles"` with a 400 error.

The short output does not mean a smaller bill. A title may be a single sentence, but you pay for the full thinking tokens behind it.